After an MCP tunnel certificate is archived through the Claude Admin API, a 200 response describes that certificate. In the example response, `id` holds a value such as `tcrt_01JmWq4ZxnBvR7tKpY2sLdH9`, `tunnel_id` holds one such as `tnl_01Hx9Kp2RtQvMn3sWbYdLcF8`, and `type` is `"tunnel_certificate"`. Three timestamps, `archived_at`, `created_at` and `expires_at`, appear next to a `fingerprint`. This return value of the beta Archive Tunnel Certificate endpoint, which is deprecated and superseded by the Claude API's `/v1/tunnels`, is called a `BetaOrganizationTunnelCertificate` object.